`clientId` and `issuer` are the two basic string fields of `inferenceIdpOidc`, the managed Claude Code setting (v2.1.347 or later) for signing in to an LLM gateway with company accounts. `clientId` holds the client ID that the identity provider issued, and it is always required. `issuer` holds the identity provider's issuer URL. It is required too, unless both `authorizationUrl`, the authorization endpoint, and `tokenUrl`, the token endpoint, are set.

```json
{
  "inferenceIdpOidc": {
    "clientId": "YOUR_CLIENT_ID",
    "issuer": "https://login.microsoftonline.com/YOUR_TENANT_ID/v2.0"
  }
}
```